To check whether Claude Code started in screen reader mode, and how it was turned on, listen to the first line of output. A launch with `--ax-screen-reader` produces `[Screen Reader Mode: on via flag]`. When the `CLAUDE_AX_SCREEN_READER` environment variable is responsible, the text is `[Screen Reader Mode: on via env]`. The `axScreenReader` setting yields `[Screen Reader Mode: on via settings]`. This opening message is the mode's confirmation line.